Starting a coordinator session can fail with a `400` even though nobody paused the coordinator itself. On a self-hosted Claude Managed Agents server, this happens when one of its listed subagents is paused. The paused agent's own new sessions, messages, and tool confirmations fail the same way, while tool results go through as long as no interrupt is part of the request. To recognize the case in code, check whether `error.details.error_code` equals `agent_paused`.